**Getting an end customer to the Verification Portal from Claude Platform on AWS**

A developer on Claude Platform on AWS who needs a user profile's end customer to reach the Verification Portal first generates a link for that customer. The link is called an enrollment URL, and it comes from Create Enrollment URL, which is `POST /v1/user_profiles/{user_profile_id}/enrollment_url` in the User Profiles API (beta). Integrations built on the Claude API follow a different route and create an action URL for this purpose.